A site reliability engineer scripts a nightly job that pipes a log excerpt into a custom Claude Code command. Her output contains a notice that the command `didn't run a shell command that reads piped text`.

This message comes from a Claude Code skill or command, and the fix has two parts. Pipe nothing in, and type the input as arguments after the command name:

```
claude -p "/<name> <arguments>"
```

Here `<name>` is the skill or command and `<arguments>` is the text she supplies. Only arguments that she trusts should go there. So she doesn't paste the raw log text into that spot as a substitute for the pipe. She drops the pipe from the job and passes a short service name that she wrote herself.